Another application pins a museum's ticketing cluster to Google Kubernetes Engine (GKE) 1.35 for now. The web team wants to add exhibit-copy agents there without waking up one morning to broken sandboxes.

The risk is real for self-hosted Claude Managed Agents. On GKE versions earlier than 1.36.3-gke.1767000, an install uses the `v1alpha1` API of the Agent Sandbox add-on, and an automatic GKE upgrade can break the sandboxes. What to do depends on the release being installed:

- **Latest release, new install:** hold automatic upgrades, install, and migrate the sandboxes before the hold ends.
- **Release 0.16.0:** remain on GKE 1.35 and hold automatic upgrades. GKE can't move a cluster back to an earlier minor version, so an unwanted jump can't be undone.

The add-on also needs at least 1.35.2-gke.1269000, so the team should check the cluster's exact version.